**Using Claude Code on Bedrock or Vertex without exposing keys**

Keeping a secret key or access key unexposed is possible when Claude Code is accessed via either Bedrock or Vertex. On Bedrock, a user who wants to avoid needing full AWS credentials can choose the AWS feature called Bedrock API keys. The alternative there relies on the AWS CLI: set it up first, add the required configs next, and start Claude Code with Bedrock last. The command for that first step is `aws configure`.